Jonas administers a Claude apps gateway for a retailer. His AWS account has been granted a model on Amazon Bedrock's Mantle endpoint under an ID that the gateway doesn't know, and he wants developers to be able to use it.

This takes two edits in `gateway.yaml`. First, add an entry to the top-level `models:` block whose `upstream_model` maps the `mantle` upstream's name to the Mantle ID. Second, put that entry's `id` in the upstream's own `models` field, because only models listed there go to Mantle:

```yaml
upstreams:
  - name: mantle-east
    provider: mantle
    region: us-east-1
    models: [team-model]
    auth: {}
models:
  - id: team-model
    upstream_model:
      mantle-east: <mantle-model-id>
```

The names `mantle-east` and `team-model` are Jonas's own choices, and `<mantle-model-id>` stands for the real ID. The `mantle` provider requires Claude Code v2.1.283 or later on every replica.